The data sharing setup for Claude Opus 5.6 on Claude Models on Google Cloud (Google managed) grants Anthropic access to your prompts to the model and its responses. It has three steps:

1. In Model Garden, consent to the Advanced AI Safety Addendum for your project.
2. Open the Claude Opus 5.6 model card, click **Enable**, answer the questions, and accept the terms.
3. Send a `setPublisherModelConfig` request for every location that you use.

With a private offer, step 2 changes: accept the offer in Cloud Marketplace, and use the `enableModel` API to enable the model's location.